**Writing failure hooks that don't depend on message wording**

Branching on the full wording of a failure message is unreliable in Claude Code, since that text varies from tool to tool and from failure to failure. A handler should base its decisions on `tool_name`, on `is_interrupt`, and on a first line of the form `Exit code N`, and use everything else only for display. The message, which generally matches what Claude sees as the tool's result, arrives in the `error` field of `PostToolUseFailure` input.